# Migration checklist: rewriting an older computer use declaration

Moving an integration from `computer_20251124` to the `computer_toolset_20260801` toolset changes what goes in the request's `tools` array. The toolset is one entry that gives Claude 17 member tools, such as `screenshot`, `type` and `zoom`. Some models, such as Claude Opus 5.5 on the Claude API, accept only the toolset. Claude Opus 4.7, Claude Opus 4.6, Claude Sonnet 4.6 and Claude Opus 4.5 support computer use only through `computer_20251124`, with a beta header.

**1. Replace the old entry instead of adding to it.** One request can't hold both a `computer_toolset_20260801` entry and a `computer_20251124` entry. Any other tool named `computer` conflicts with the toolset in the same way.

**2. Delete the retired fields.** Leaving any of these on the new entry produces an `invalid_request_error`.

| Old field | Why it is gone |
| --- | --- |
| `name` | The toolset version fixes the member names. |
| `display_width_px`, `display_height_px`, `display_number` | Coordinates always use the pixel space of the screenshots you send back. |
| `enable_zoom` | Zoom is now a member tool, controlled through `configs`. |

**3. Keep to the four accepted parameters.** `type` is mandatory and must be `computer_toolset_20260801`. The other three, `configs`, `cache_control` and `allowed_callers`, are optional, and `["direct"]` is the only value `allowed_callers` takes.

```json
{ "type": "computer_toolset_20260801" }
```

**4. Review the member defaults.** `configs` is keyed by member name. Each member has an `enabled` setting, which is `true` for all 17 unless you change it, and a `defer_loading` setting for tool search, which starts as `false`. Members left out of `configs` keep those defaults. The minimal entry above therefore offers `zoom` to Claude, so confirm that your environment can produce zoom images or disable that member.